Progressive disclosure reduces input tokens on the Claude API by sending the model what the task needs and letting the model fetch the rest. One application is tool search with `defer_loading` on rarely used tools, so that definitions load only when needed; it pays once schemas run past roughly 10K tokens. In cost optimization this belongs to the free wins, the levers that lower spend without lowering output quality. Each technique has conditions under which it is skipped.